**Q: After `helm uninstall`, a Secret called `mcp-tunnel` is still in the namespace. Leftover junk? I was about to delete it before running setup again for our Claude Enterprise MCP tunnel.**

Don't delete it. This command leaves the `mcp-tunnel` Secret in place:

```bash
helm uninstall mcp-tunnel -n mcp-tunnel
```

The Secret can hold a certificate authority (CA) that is already on the tunnel, and setup keeps that CA when it runs again. The rule covers Argo CD installs as well as Helm. Docker Compose has an equivalent: the `data/` directory can hold the CA there, so it has to survive a rerun too.

If your install uses a different install name, read that name wherever `mcp-tunnel` appears. Among the Helm cases for rerunning setup, uninstalling fits only a failed first install.